**From a platform team lead:** Which agent definitions have to be edited before we redeploy an older self-hosted Claude Managed Agents release over 0.20.0, and can we do it afterwards?

**Answer:** Make the edits while 0.20.0 is still running. Two kinds of agent need them:

1. **Agents with a session advisor.** Remove the advisor from each one. The old release can't start sessions for those agents.
2. **Agents whose `multiagent` type is `multiagent_20261001`.** Change the type to `coordinator`. Left as it is, the old release refuses the agent's sessions or drops its subagents. When such an agent has no subagents, remove `multiagent` instead of changing the type.

An agent that uses both features needs both edits.